**`policy_attestations` on beta user profiles (Java SDK)**

`policy_attestations` is a field that version 3.18.0 (2026-12-07) of the Anthropic Java SDK added to beta user profiles. Both reading and writing it required the caller to pass the beta value `platform-efs-attestation-2026-11-05`. Each value in the field was an object, and null withdrew that value. The eligibility list methods did not need the caller to pass the beta value, because they sent it themselves.